**I heard a beta header unlocks 300k-token outputs. Which header, and will it work on my regular Messages calls?**

The beta header is `output-300k-2026-03-24`, and it applies to the Message Batches API. It does not raise the synchronous Messages API limit. In batches it allows up to 300k output tokens on these models:

- Claude Opus 5.5, Claude Opus 5, Claude Opus 4.8, Claude Opus 4.7, Claude Opus 4.6
- Claude Sonnet 5.5, Claude Sonnet 5, Claude Sonnet 4.6
- Claude Haiku 5.5

Claude Fable 5 is absent from that list, so plan around its 128K-token maximum output. To generate something longer than 128K tokens in a single response, choose one of the nine models above, submit the request as a batch, and include the header. The feature is in beta.